claude.ai, at https://claude.ai, is the site for users who want to chat with Claude, Anthropic's family of large language models. It serves a different purpose from the developer resources of Claude Platform. The Claude Console at https://platform.claude.com/ is for crafting and testing prompts in the browser, and the Quickstart teaches developers to make a first API call.